Soil reports for a farming cooperative stopped halfway when the analysis job ran out of money. The developer doubled the allowance, but nothing moved.

The job is a workflow run, an agent-written program executing many agents, in Claude Managed Agents (dynamic workflows, beta). Raising or removing a session's budget resumes the runs that the budget paused, with two exceptions worth checking:

- **An interrupt also paused the runs.** Changing the budget doesn't resume them. After raising or removing it, send a `user.message` asking the agent to continue its runs.
- **The session's usage includes a model with no list price.** Only removing the budget resumes the runs; raising it doesn't.

A colleague had sent `user.interrupt` earlier, so the developer sends the message. Acting quickly matters: a paused run's lifetime keeps passing, and the run can end with `timeout_error` while still paused.